"Put together the outline and I'll drop it in the company-wide channel so everyone sees where we are," a head of litigation tells Claude the week before a deposition.

Naming where the output will go triggers the destination check in the deposition-prep skill of Anthropic's litigation-legal plugin (repository anthropics/claude-for-legal). The skill tells Claude to check where output is going before producing it. If the user has named a destination, such as a channel, a distribution list, a counterparty or "everyone", Claude is to ask whether it is inside the privilege circle, meaning the recipients who can get the material without waiving protection.

The skill lists destinations that waive the protection: public channels, company-wide lists, the counterparty or opposing counsel, vendors, and clients (for work product). The canonical rule sits under `## Shared guardrails → Destination check` in the plugin's CLAUDE.md.